**Q: I came across something called Redacta on the Claude marketplace. What does it actually do?**

Redacta is a plugin listed on the Claude marketplace at claude.com/marketplace/plugins/redacta. It pseudonymises patient identifiers and personally identifiable information (PII) in text, and it can restore them afterwards. Pseudonymising here means swapping details such as names, dates of birth or NHS numbers for labelled tokens. The listing summarises the plugin as: "Pseudonymise patient identifiers and PII in text, and restore them — on-device, nothing leaves your machine." The work therefore runs in both directions, replacing identifiers and putting them back, and according to the listing it happens on the user's own device.